**How many eval runs does a model and effort cost search on Claude actually take?**

It can take very few. Treat each pairing of a Claude model tier and an effort setting as a cell. The cost walk enters at the highest cost-plausible new-generation tier at low effort, steps down a tier when a cell clears the quality floor, and raises effort when it fails. Replayed against a measured migration on an ordinary-workload eval, this walk reached the eventual winner in two cells. The entry cell passed at low effort, and the tier below also passed at low effort once the prompt was clean. That count comes from one measured migration, so re-measure on your own eval.